Claude Academy's career planning guide separates two ways AI shows up in a job and ties each to different skills. Augmentation means collaborating with AI as a thinking partner, and roles heavy on it require strong judgment and creative direction. Automation means delegating routine work to AI entirely, and work focused on it demands technical fluency in managing AI systems. The Anthropic Economic Index shows which pattern people in a given occupation follow.